Priya builds a recipe-planning agent on the Claude API. Weeks ago it saved a garbled ingredient list into its memory store, and although the memory has been corrected since, the bad text still turns up whenever she reads through the history. She wants that one old entry blanked out.

The history consists of memory versions, each recording a single change to a memory. The Claude API has a beta endpoint for her case, Redact a Memory Version:

```
POST /v1/memory_stores/{memory_store_id}/memory_versions/{memory_version_id}/redact
```

Priya puts the ID of the store and the ID of the garbled version into the path and sends a POST, with the beta header `anthropic-beta: agent-memory-2026-07-22` used in the reference examples. When she retrieves that version afterwards, the request still succeeds, but its `content`, `path`, `content_size_bytes` and `content_sha256` are `null`.